Whenever a supplier changes a price, a catering company's menu-planning chat drops a note to Claude onto the end of the stored conversation. The price feed has no sense of timing, so the note sometimes lands directly after one of Claude's ordinary text replies.

These notes are mid-conversation system messages, `role: "system"` entries inside the Claude API's `messages` array, available only on models that support them. Their position is restricted. One may come after an `assistant` message only when that assistant message ends in server-tool use. In every other case it must come after a user message. It must then be the final entry in `messages` or be followed by an `assistant` turn.

A plain text reply does not qualify, so the TypeScript code holds the note until the next user message:

```typescript
messages: [
  ...history,
  { role: "user", content: userMessage },
  { role: "system", content: "Salmon is now priced higher per kilo." },
],
```